Someone maintaining an interactive fiction engine on the Claude API adds a counter named "times a person read our content" and increments it for every record Anthropic sends about staff handling of that content. The total mixes two different things.

Access Transparency writes two event types to the Compliance API Activity Feed, each with its own trigger. An `anthropic_access` event requires a human view. A `cmek_preserve` event is written when content is preserved beyond the standard retention window, whether a human reviewer or an automated safety pipeline initiated it. It is the only event that automated processing can initiate.

Both types carry the same fields, so one parser handles them, but the counter must branch on `type`. Only `anthropic_access` belongs in the human-view total. A `cmek_preserve` event goes in a separate preservation tally, because it alone does not show that a person was involved.